Resending history and reading a reply follow opposite rules once Claude's MCP connector, the beta for calling tools on a remote MCP server, has its tool list pinned with `mcp-client-2026-09-15`. That beta is available on the Claude API and Claude Models on Google Cloud (Anthropic managed). For resending, nothing is removed: every assistant message returns to the API exactly as received. For reading, code that takes `content[0]` has to pass over one kind of block. The blocks kept in the first case and skipped in the second are `mcp_tool_listing` blocks.